`marketplace_created`, `marketplace_updated` and `marketplace_deleted` are Compliance API Activity Feed events about plugin marketplaces in Claude Enterprise organizations. `marketplace_created` is emitted when the first upload creates the library marketplace. `marketplace_updated` is emitted when a marketplace's default installation setting changes, or when an administrator or owner starts a synchronization in claude.ai. `marketplace_deleted` is emitted when a marketplace is deleted in claude.ai together with its plugins, with no per-plugin events.